**Coming from chat-style APIs, I went looking for a `messages` array on my Claude Managed Agents session. How does text reach the agent?**

It travels as an event. In the TypeScript SDK, call `client.beta.sessions.events.send` with the session ID and an `events` array that holds a `user.message`:

```typescript
await client.beta.sessions.events.send(session.id, {
  events: [
    {
      type: "user.message",
      content: [{ type: "text", text: "Review the auth module" }],
    },
  ],
});
```

The event's `content` is an array of blocks, and your words go in the `text` field of a block whose `type` is `"text"`. Open the session's event stream before making this call, because the stream delivers only events that occur after it opens.